**Q: Sorting by plugin name works until I add `group_by[]=product`, and then I get a 400. What's the restriction?**

On the Claude API's `GET /v1/organizations/analytics/plugins`, `order_by` supports `plugin_name` (the default), `distinct_user_count`, `install_count` and `invocation_count`. An unsupported value returns 400.

Your error comes from a second rule. If the request has `group_by[]`, or a filter on `product`, `rbac_group_id` or `user_id`, then sending `order_by=plugin_name` returns 400, and so does sending `order` without `order_by`. Naming a metric avoids both cases:

```
GET /v1/organizations/analytics/plugins?date=2026-03-02&group_by[]=product&order_by=invocation_count
```